A health informatics student has no hospital credentials and wants to try an agent against a FHIR server without logging in. mcp-server-fhir, the experimental FHIR connector in the anthropics/healthcare repository, works without auth against `launch.smarthealthit.org` when it is given the bare `/v/r4/fhir` URL. The server address can be set through the `FHIR_BASE_URL` environment variable or passed as the `base_url` argument of `connect`.

If the student later wants to practice the sign-in flow, the bare URL is not enough. A SMART login against `launch.smarthealthit.org` needs a sim-encoded `iss`, and that value comes from the site's launcher UI. The README lists this behavior among the limitations of mcp-server-fhir: the bare URL serves the no-auth case, and the launcher-provided `iss` serves the SMART login case.